**Q: I'm on Claude Pro. Gmail attachments are just a Team and Enterprise thing, right?**

No, Pro is included. Having Claude download a file attached to one of your emails through the Gmail connector, and then read or work with it, is available on five plans: Pro, Max, Ultra, Team, and Enterprise. The feature covers attachments such as PDFs and Office files.

Team and Enterprise differ from the others in setup, because an Owner or Primary Owner has to enable the Gmail connector first on those two plans. Being on a listed plan also doesn't guarantee access inside an organization. Opening attachments isn't available in every organization, or when an organization blocks reading email or sets it to need approval.